**Q: An old branch of our code handles `"file_unchanged"` from the Read tool and checks for `"seeded"`. What was that about, and does it still apply?**

That shape applies to Claude Code versions before v2.1.317. On those versions, the `Read` tool in the Python Claude Agent SDK returned type `"file_unchanged"` when a file hadn't changed since Claude last read it in the same session. The content wasn't repeated, and `file` held only `filePath`.

A top-level `source` key was `"seeded"` when Claude's earlier copy came from a CLAUDE.md or memory file loaded at startup and not from a Read call:

```python
{
    "type": "file_unchanged",
    "file": {"filePath": "/home/dev/app/CLAUDE.md"},
    "source": "seeded",
}
```

Keep that branch if you still run a version older than v2.1.317.